`folder` and `file` are desktop-only parameters of `claude://` Code links. The Claude mobile apps for iOS and Android ignore both of them. The parameters that do prefill the Claude Code new-session composer on mobile, through `claude://code/new`, are `q` (or its alias `prompt`), `mode`, `repo` and `branch`. These mobile links require Claude Code access on the account.